**Q: My team lead assumes App Attest for Claude is a finished, generally available Swift library that runs on whatever iOS version our users have. True?**

Not at the moment. App Attest, which lets an iOS or macOS app authenticate to the Claude API directly from the device, is used through the Claude for Foundation Models Swift package, hosted at github.com/anthropics/ClaudeForFoundationModels. That package is in beta, which has two consequences for your planning. It requires the OS 27 betas, so it doesn't cover every OS version that your users might run. Its APIs might also change during the beta, so Swift code that you write against the package today may need updates later.